A script that creates an Enterprise Frontier Safeguards (EFS) workspace through the Claude Platform Admin API may get `baa_confirmation_required` back. The next step is to create that workspace in the Claude Console. A company that needs Anthropic to approve one user profile for its whole application should begin in the Console as well, since it is able to request that approval.